# Decision Guide: Reusing Skills and Configuration Across Folders in Claude Code

The right method depends on where the configuration lives and who needs it.

**It is in a subdirectory of the primary working directory, and you need it now.** Run `/add-dir` with that path. On Claude Code v2.1.257 or later, its skills, commands, and subagents load until the session ends, without a new working directory.

**It is outside your working directories, and you want it every time.** On v2.1.349 or later, list it under `permissions.additionalDirectories` in the project's `.claude/settings.local.json`; saving it in this project with **Yes, and remember this directory** in `/add-dir` already covers that step. Next, start Claude Code in the listed directory and accept the trust dialog if shown. Last, start it in the project, and if the dialog appears there, accept and restart.

**The project isn't in a Git repository, or Git has ever tracked `.claude/settings.local.json`.** Listing won't serve. Use the `--add-dir` flag.

**You are building on the Agent SDK.** Set `additionalDirectories` in TypeScript or `add_dirs` in Python. Each entry reaches Claude Code as `--add-dir` and gets the loading exceptions of a flag-added directory, despite the TypeScript name matching the settings key.

**You want it in every project.** Put files in `~/.claude/agents/`, `~/.claude/output-styles/`, or `~/.claude/settings.json`.

**A team needs it.** Package the configuration as a plugin that teams can install.

**You want to work with one folder's `.claude/` configuration.** Launch Claude Code from the directory that contains it.